**Managing skills from Rust through the beta client**

Skills can be created, fetched, listed and deleted with the beta client of the Anthropic Rust SDK, which provides no method for updating one. Creation (`POST /v1/skills`) and lookup by ID (`GET /v1/skills/{skill_id}`) each produce a `BetaSkill`, listing (`GET /v1/skills`) produces `Page<BetaSkill>`, and deletion (`DELETE /v1/skills/{skill_id}`) produces `BetaDeletedSkill`. The matching methods are `create(SkillCreateParams)`, `retrieve(SkillRetrieveParams)`, `list(SkillListParams)` and `delete(SkillDeleteParams)` on `client.beta().skills()`.

```rust
// query is a SkillListParams
client.beta().skills().list(query).await
// returns Page<BetaSkill>
```